**What goes into and comes out of a Java tool function**

An object arrives and a content value leaves. When the Claude Java SDK's beta tool runner, its automatic tool loop, executes a `BetaRunnableTool`, the function gets the parsed arguments as an instance of the input class, such as `input.n` below. Its return value must be a `BetaToolResultBlockParam.Content`. A number is encoded as a string first, and that text is wrapped using `BetaToolResultBlockParam.Content.ofString()`.

```java
@JsonClassDescription("Square a number")
static class Square {
    @JsonPropertyDescription("Number to square")
    public double n;
}

BetaRunnableTool square = BetaRunnableTool.of(
    Square.class,
    input -> BetaToolResultBlockParam.Content.ofString(String.valueOf(input.n * input.n)));
```